**Q: Is there any platform where task budgets have left beta, maybe the direct Claude API? I'm writing a readiness note for my team.**

No. Task budgets, the advisory token allowance that you give Claude for a whole agentic loop, have beta status on each platform that offers them:

- Claude API
- Claude Platform on AWS
- Claude Models on Google Cloud (Anthropic managed and Google managed)
- Microsoft Foundry (hosted on Anthropic and hosted on Azure)

Your note should also say that support is limited to select models everywhere, and that the selection varies by platform. The Claude API lists 15 models, while Microsoft Foundry hosted on Azure lists six. The feature is used through the Messages API with the beta header `task-budgets-2026-03-13`.